**The 100-item ceiling on MCP completions**

One hundred is the largest number of suggestions that a Model Context Protocol (MCP) server may place in one reply to `completion/complete`, according to the 2026-07-28 schema. A server that finds 250 matching options therefore cannot list them all in a single response. The cap applies to the required array of strings named `values`, which sits in the `completion` object of `CompleteResult`:

```ts
completion: { values: string[]; total?: number; hasMore?: boolean };
```